Marcus is adding tests to a dozen modules with several Claude Code instances. He keeps a text file of who is doing what and hands out the next module by hand whenever an instance frees up. The file is always slightly out of date.

Claude Code agent teams include a shared task list that can replace it. An agent team is a lead session plus teammate sessions working together; the feature is experimental and disabled until Marcus sets `CLAUDE_CODE_EXPERIMENTAL_AGENT_TEAMS=1`. The lead breaks the job into tasks, and agents can look at the list to see each task's status and claim work that is still available.

One condition applies: only agents that have the Task tools can use the list this way. In a session that has those tools, Claude Code gives in-process teammates `TaskCreate`, `TaskGet`, `TaskList`, and `TaskUpdate`.